`user_profile_id` on the external key is the field to inspect after a `key_profile_mismatch` error, which a platform offering Enterprise Frontier Safeguards (EFS) on Claude Platform can get while attaching a customer's key. The field is spelled `userProfileId` in Java, `userProfileID` in PHP, and `UserProfileID` in C# and Go. If its value is wrong or missing, and no workspace uses the key, the platform can delete the external key and add the customer's key again.